**I'm fairly new to Zoom's Windows SDK and want one button that shuts down every AI feature in the meeting. What do I call, and what happens to the material the AI already produced?**

Call `TurnOffAllAICompanions(deleteAssets)` on `IMeetingAICompanionController`, the controller for Zoom's AI Companion features in the Meeting SDK for Windows. The bool `deleteAssets` decides whether the meeting assets are kept or deleted. The example in the partner-built Zoom plugin (Anthropic's knowledge-work-plugins repository) makes two checks first: `IsTurnoffAllAICompanionsSupported()` and then `CanTurnOffAllAICompanions()`. Watch the casing, since the first name spells it `Turnoff` and the others spell it `TurnOff`.

```cpp
if (aiCtrl->IsTurnoffAllAICompanionsSupported()) {
    if (aiCtrl->CanTurnOffAllAICompanions()) {
        bool deleteAssets = false;  // Keep or delete meeting assets
        aiCtrl->TurnOffAllAICompanions(deleteAssets);
    }
}
```